**Proof of ownership when the address matches but isn't confirmed**

Your app sees a first-time Sign in with Claude (beta) user whose email address matches an account, and the browser is even logged in to that account. Linking can still be premature: an open session alone never justifies saving the new `sub` identifier there. Look at the ID token to decide. You need a one-time login to the matching account, and you refuse the link if the user logs in to a different one, whenever the token lacks the `email_verified` claim.